# Experiment Plan: Three Output Cuts for a Claude Scheduling Agent

The agent under test runs on the Claude API, calls calendar tools in a loop, and talks with a user over several turns. Each experiment removes output tokens, and each is judged on an eval, a set of scored test tasks.

**Experiment A: a submit tool.**
*Change:* add a tool that the model calls to hand in its final answer, with the tool's schema describing the output.
*Rationale:* for an agent, no output shape is tighter.
*Watch for:* content the task needs that the schema leaves no room for.

**Experiment B: silence between tool calls.**
*Change:* instruct the agent to write nothing between its tool calls.
*Rationale:* the interface never displays that text, and nobody reads it in logs, which makes the instruction a candidate to test.
*Watch for:* lower quality on long tasks, where commentary can help the model keep on track.
*Prerequisite:* look up the target model in the Thinking documentation, which lists the models that write progress updates. On those models the notes come back as thinking blocks, so read that model's migration notes before writing the instruction.

**Experiment C: shorter replies to the user.**
*Change:* cap the conversational replies at a brief, fixed layout.
*Watch for:* knock-on effects. A shorter reply shows the user something different, and that can change how the conversation continues.
*Eval requirement:* user turns must respond to what the agent actually said. A script that replays the same user messages whatever the agent replies cannot measure this effect.